**Questions and answers on running multistep jobs with Claude's bash tool**

*Which tool type should a new Claude API integration declare?*
Declare `bash_20250124`, the current version. It works without a beta header on every model from the retired Claude Sonnet 3.7 onward, which covers all current Claude models.

*An older project uses `bash_20241022`. Will it run on a current model?*
No. That version functions only with the Claude Sonnet 3.5 model from October 2024, now retired. It also depends on the `anthropic-beta: computer-use-2024-10-22` header and appears only in the SDK's beta namespace.

*Can Claude finish a task that takes several commands?*
Yes, by chaining tool calls. One sequence runs `pip install requests`, creates a script with a `cat > fetch_joke.py << 'EOF'` heredoc, and then runs `python fetch_joke.py`. The application's shell session keeps its state, so the file from the second call is present for the third.

*How does each command's output reach Claude?*
The application answers every `tool_use` block (Claude's request) with one `tool_result`. In Python, where `content` is the request block:

```python
{"type": "tool_result", "tool_use_id": content.id, "content": result}
```

If a response held several requests, their results share the next `user` message.

*Would a strict validator allow the joke task?*
A sample Python validator would block it. That validator splits the command with `shlex.split`, refuses empty or unparseable input, and accepts only `ls`, `cat`, `echo`, `pwd`, `grep`, `find`, `wc`, `head` or `tail` as the first token, which excludes `pip` and `python`. Later tokens are refused if they equal `&&`, `||`, `|`, `;`, `&`, `>`, `<` or `>>`, or start with `$` or a backtick, so the spaced `>` fails too. Your application sets its own allowed commands and operators.